When a legacy system is migrated, its critical business logic can be preserved, and comprehensive documentation can be generated for code that never had any, according to Anthropic's Code Modernization Playbook. The playbook attributes both results to agentic coding tools, which it also says understand context across a whole codebase. The tool it names as an example of this group is Claude Code.